**Q: I don't care about the intermediate messages. With `ClaudeSDKClient` in Python, where's the final answer to my prompt?**

It's on the `ResultMessage`. In the Python Agent SDK (`claude-agent-sdk`), loop over `receive_response()`, test `isinstance(message, ResultMessage) and message.subtype == "success"`, and read `message.result` when both conditions hold.

```python
import asyncio
from claude_agent_sdk import ClaudeSDKClient, ResultMessage


async def main():
    async with ClaudeSDKClient() as client:
        await client.query("Just say hello")
        async for message in client.receive_response():
            if isinstance(message, ResultMessage) and message.subtype == "success":
                print(f"Result: {message.result}")


asyncio.run(main())
```

No `break` is needed, because `receive_response()` yields messages up to and including the `ResultMessage` and then ends. If you called `interrupt()` on an earlier task, drain that task's messages with a separate `receive_response()` loop first, or this loop will read the old task's messages.